Missing days make a timeseries misleading once it is drawn on a continuous axis, according to the graphing skill in the claude-tag-data-viz plugin. If nothing happened on those days, zeros are the right fill. If the data was only sampled sparsely, zeros would be false, and the gaps should not be filled that way. For the first case, the skill's chartkit module provides this helper:

```python
zero_fill_days(pairs)
```